PDF Viewer, a plugin on the Claude marketplace, includes six items. The first is a component named "PDF", which runs on the user's computer. The second is a skill named `view-pdf`, described as an interactive PDF viewer. The remaining four are slash commands, meaning commands whose names begin with a slash:

- `/annotate`
- `/fill-form`
- `/open`
- `/sign`